**Half an hour at most for a soil report**

A farm-planning app asks Claude to run soil-moisture models that usually finish in ten minutes and occasionally hang. Mei wants Claude to know that no single pause will outlast thirty minutes.

Async tools on the Claude API, available on models that support them, let her app answer the slow custom tool call at once and deliver the output later. Claude pauses by calling the wait tool, whose optional `max_wait_seconds` field states the longest that one wait can last. The value is an integer number of seconds between `1` and `86400`, so thirty minutes is `1800`:

```json
{ "type": "wait_20261101", "name": "wait", "max_wait_seconds": 1800 }
```

A fraction such as `0.5` or a figure above `86400` falls outside the field's range. The API passes the value to Claude without enforcing it, which means Mei's own loop has to keep the timer and apply the limit.